Claude for Government is the Anthropic product that carries FedRAMP High authorization. Users work with it in the Claude Desktop app, where it covers both Chat and Claude Code. The app connects to a dedicated government environment, and that environment sits inside Palantir's FedRAMP High boundary. Anthropic notes that the product has no web-based experience and no mobile access.